"Which opt-in string do uploads need?" asks a new hire at a crossword-publishing company. She is scripting the setup for a clue-checking agent over raw HTTP, and has already found the header for creating the agent. Two steps remain: uploading a style guide and adding a reusable skill.

No string is needed for either step. The Files API and the Skills API on Claude Platform are out of beta, and requests to them need no `anthropic-beta` header. They still need what all endpoints require: an `anthropic-version` header (for example `2026-10-21`) and an API key, in `x-api-key` or as `Authorization: Bearer <key>`.

Claude Managed Agents endpoints differ. The call that creates the agent, and later its sessions, must add `anthropic-beta: managed-agents-2026-04-01`. Her script sets that header on the Managed Agents calls and leaves it off the file and skill calls.